An automation engineer at an insurance office has an agent in which Claude operates a computer. She plans to upgrade the model to Claude Fable 5.2 and asks whether changing the model name is enough.

It is not, unless she runs on Amazon Bedrock. The feature is called computer use, and Anthropic says that using it with Claude Fable 5.2 requires switching to this toolset:

```
computer_toolset_20260801
```

Her upgrade therefore has two parts: setting the model to `claude-fable-5-2` and switching to `computer_toolset_20260801`. Amazon Bedrock is the only exception Anthropic names, since Bedrock doesn't need that toolset. If her agent runs on the Claude API, Claude Platform on AWS, Google Cloud, or Microsoft Foundry, she makes the switch.